**Taking a plugin away from members without losing it**

Deleting a plugin in Claude Enterprise is permanent, so a team that may want an organization-owned plugin back should withhold it. Changing the organization-wide installation setting alone is not enough, since members of a group with its own setting follow that group's value. After the organization-wide write, the script reads `GET /v1/organizations/plugins/{plugin_id}/installation_settings` in the Plugins API and removes or rewrites each group entry, issuing the writes sequentially and never concurrently. The value to write organization-wide, and on any group setting that is kept, is `not_available`.